An organization on Claude's Team or Enterprise plan has to apply before its IT staff and admins can provision MCP connectors through an identity provider such as Okta. The application is for the beta of enterprise-managed authorization, which Anthropic announced on June 18, 2026, for those two account types.